To brief an escape room's Claude booking assistant, a Python developer pastes the house rules into the chat box at the start of every test. Customers obviously cannot be asked to do that, and they should not read the rules briefing either.

The Streamlit app in Anthropic's customer support guide seeds the history itself. `st.session_state.messages` begins with a user turn holding `TASK_SPECIFIC_INSTRUCTIONS` and an assistant turn saying `"Understood"`. The `if` check sets them only when `"messages"` is not yet in session state.

```python
if "messages" not in st.session_state:
    st.session_state.messages = [
        {"role": "user", "content": TASK_SPECIFIC_INSTRUCTIONS},
        {"role": "assistant", "content": "Understood"},
    ]

for message in st.session_state.messages[2:]:
    if isinstance(message["content"], str):
        with st.chat_message(message["role"]):
            st.markdown(message["content"])
```

The `[2:]` slice starts the display after those two entries, so they stay in the history sent to Claude while remaining invisible to the customer.